While taking stock of what each installed app reports to its vendor, a desktop administrator at a manufacturing company reaches Claude. Model requests go to the company's own cloud provider, and he wants to know what diagnostic data goes to Anthropic and how to switch it off without improvising firewall blocks.

In Claude Desktop on third-party (3P), the deployment mode that uses an inference provider you configure, the telemetry sent to Anthropic consists of crash reports and product analytics. Both are scrubbed of conversation and user data before they are sent. They can be fully disabled through configuration keys, so he sets those keys in the deployment's configuration, which is delivered through device management (MDM), a bootstrap server, or the admin console.

This telemetry is independent of the optional export of session activity to the organization's own OpenTelemetry collector.